**How do I see, and then change, the encryption keys and storage buckets for a user profile on Google Cloud's Agent Platform?**

The Claude API beta handles both on one path under the user profile, which is the record that registers one of your end customers:

```
GET  /v1/user_profiles/{user_profile_id}/providers/google/data_controls
POST /v1/user_profiles/{user_profile_id}/providers/google/data_controls
```

The GET, called Get Google-Managed Data Controls, returns the profile's encryption keys and storage buckets for Claude on Google Cloud's Agent Platform, along with each region's status. The POST, called Update Google-Managed Data Controls, turns a control on or off, or changes the key or bucket set for a region. Any controls and regions you leave out of the update stay as they are.